**Q: My developers run Code sessions over SSH from Claude Desktop on 3P with Google Cloud's Agent Platform. Where does the remote machine look for the service-account file?**

On a Linux or macOS host, a Code session over SSH uses the file at the same place under the user's home folder on that host as `inferenceVertexCredentialsFile` points to on the local computer. That mapping depends on the local path being inside the home folder. If the file is outside the home folder on the local computer, those sessions need a launcher.

With `inferenceVertexCredentialsFile` unset, the SSH sessions use the file that this command leaves on the remote host:

```
gcloud auth application-default login
```